Projects that rely on computer use have a tool identifier to update as they move Messages API code to Claude Haiku 5.5. The version to retire is `computer_20250124`. Teams calling the model through Amazon Bedrock may choose `computer_20251124`, which also works there. The general replacement, and the one to reach for on other platforms, is the toolset named `computer_toolset_20260801`.